**I've just started using OpenReplay, and I assumed that pulling data from it through Claude would mean learning some special query syntax first. Is that right?**

No. According to its Claude Marketplace listing, the OpenReplay plugin for Claude lets you query your OpenReplay data using natural language, meaning ordinary sentences like the ones you would write to a colleague. You describe what you want to find in your own words. The listing names two things you can do with user sessions in particular: search them and replay them. You can therefore look for the sessions that interest you and then play them back.